**Group and custom-role requests without a beta header**

A script that manages groups or custom roles in a Claude Enterprise (claude.ai) organization can drop its user-management beta header, or leave it in, since requests carrying it are accepted unchanged. The requirement ended on August 19, 2026, when the endpoints for members, invites, groups, and custom roles came out of beta. These are the Admin API's user-management endpoints, and the header they once needed for groups and custom roles is `anthropic-beta: ce-user-management-2026-07-13`.